The Browser Toolset Quickstart in Claude Quickstarts (GitHub repository anthropics/claude-quickstarts) is the minimal example of Claude's browser toolset, `browser_toolset_20260801`, over the Chrome DevTools Protocol (CDP). It comes in Python and TypeScript and has three parts: a small driver for one Chromium tab over CDP, a script that runs the driver with the tool runner, and a script that exercises it without a model. It shows the interface and is not production code.